**Walkthrough: a repository summary that leaves the container (Claude Managed Agents, Python SDK)**

Suppose an agent must study a repository, write a summary to `/mnt/session/outputs/`, and have that summary collected afterward. Setup takes two calls: the first defines the agent without any credentials, and the second starts a session that supplies them.

```python
import os

agent = client.beta.agents.create(
    name="GitHub Agent",
    model="claude-opus-5-6",
    mcp_servers=[{
        "type": "url",
        "name": "github",
        "url": "https://api.githubcopilot.com/mcp/",
    }],
    tools=[
        {
            "type": "agent_toolset_20260401",
            "default_config": {"enabled": True, "permission_policy": {"type": "auto"}},
            "configs": [
                {"name": "web_fetch", "enabled": False},
                {"name": "web_search", "enabled": False},
            ],
        },
        {"type": "mcp_toolset", "mcp_server_name": "github"},
    ],
)

session = client.beta.sessions.create(
    agent=agent.id,
    environment_id=env_id,
    vault_ids=[vault_id],
    resources=[{
        "type": "github_repository",
        "url": "https://github.com/owner/repo",
        "authorization_token": os.environ["GITHUB_TOKEN"],
        "checkout": {"type": "branch", "name": "main"},
    }],
)
```

The `agent_toolset_20260401` entry switches the built-in tools on with an `auto` permission policy and then disables the two web tools one by one, which suits a job confined to the repository.

On the session side, `vault_ids` attaches the vault with the GitHub MCP OAuth credential, and the `github_repository` resource clones `main` into the container before the agent begins. With no `mount_path` given, the clone lands in `/workspace/<repo-name>`. The set of mounted repositories is fixed for the session's lifetime, so summarizing a different repository means creating a new session.

Collection goes through the Files API, which both manages uploads used as session resources and serves whatever an agent wrote to `/mnt/session/outputs/`. `GET /v1/files?scope_id=...` lists the files that the session wrote there, and `GET /v1/files/{id}/content` returns the summary's contents. The SDK form of that list call passes the `managed-agents-2026-04-01` beta.